A scalable icon such as an SVG is marked with the string `"any"` in the Model Context Protocol (MCP), while specific dimensions are written width by height, as in `"96x96"` or `"48x48"`. When an icon lists no dimensions at all, an MCP client should treat it as usable at every size. Under the 2026-07-28 schema, these strings form the optional `sizes` array of `Icon`.

```json
{
  "src": "https://example.com/icon.svg",
  "sizes": ["any"]
}
```